Summarizing a case, looking up a matter, checking which tasks and deadlines are pending, going over the calendar, and locating and reading case documents are all jobs that attorneys and staff can hand to Claude with an ordinary sentence. The connection that makes this possible for firms using MyCase, 8am's legal practice management software, is the 8am MyCase plugin in the Claude marketplace. Whether document text extraction and content search are available turns on which MyCase plan the firm has.